**Replacing a home-made cap on search results**

A genealogy service has a Claude Opus 5.6 agent that searches digitized parish records. It pulled in so many pages that the developer started trimming tool results in code, occasionally dropping the relevant entry. Because this is research rather than coding, a prompt can ask the model to narrow its own searches. This text belongs at the start of the system prompt:

```text
Keep each tool output small. Use narrow search terms and print only the few lines or the one section you need. Widen only if the first look misses. The reader sees only your final answer, not your research, so anything you found and left out is lost to them.
```

In Anthropic's testing it reduced needless research but slightly lowered web research and workflow evaluation scores, so the developer checks quality on real lookups. The text isn't recommended for coding.